**Extra `GET` traffic on an Amazon Bedrock format gateway**

Routes under `/model/{model}/` are not all that reaches a gateway exposing the Amazon Bedrock format to Claude Code. Operators should expect two further request shapes:

```
GET /inference-profiles?type=SYSTEM_DEFINED
GET /inference-profiles/{profile}
```

The first line shows the system-defined query that this format's gateways receive. The second shows up only if the model configured in Claude Code is an inference profile. Together they are Claude Code's Bedrock inference profile requests.